The comps-analysis skill, published in Anthropic's financial-services repository, holds under its principle "Statistics show patterns" that the median and quartiles reveal more about a peer group than the average does. Its output checklist turns that view into a requirement: before a comparable company analysis is delivered, the statistics must include at least 5 measures, namely Max, 75th percentile, Median, 25th percentile and Min.